Bidders in a live auction app chat while a lot is open, often for only a few minutes. The developer has tried two approaches. A word-count classifier answered fast but misread sarcasm and veiled intimidation. Staff review read messages correctly, usually after the hammer had fallen.

Each result matches a known weakness. Traditional machine learning approaches such as bag-of-words models, and simple pattern matching, often have difficulty capturing tone, intent and context. Human moderators excel at understanding meaning, but reviewing content takes them time.

Needing both understanding and speed is an indicator for moderating with Claude, which pairs semantic understanding with the ability to deliver decisions quickly. Before writing the Claude API prompt, the developer should gather chat messages that should and should not be flagged, include the ones the classifier got wrong as edge cases, and review them into a well-defined list of moderation categories.